# Worked Example: From a USDJPY Request to a Carry Assessment

Suppose an analyst runs the `/analyze-fx-carry` command from the LSEG Financial Analytics Plugin, a partner-built plugin in the anthropics/financial-services repository on GitHub, and supplies only a pair:

```
/analyze-fx-carry USDJPY
```

The currency pair is the one input the command requires. Because the analyst gave no target tenor (the forward horizon to price), the default of 3M applies, and with no valuation date the analysis uses today.

**Finding the numerator.** Claude is instructed to call `fx_spot_price` for USDJPY and take the mid, bid and ask rates together with the bid-ask spread. Next comes `fx_forward_price` with USDJPY and the 3M tenor, from which Claude extracts the forward rate and the forward points and then computes annualized carry.

**Finding the denominator.** After the carry curve has been mapped, the command directs Claude to `fx_vol_surface` for the pair. Three figures are pulled out: at-the-money (ATM) vol at the 3M target tenor, the 25-delta risk reversal and the 25-delta butterfly.

**Forming the ratio.** The command's definition is:

```
carry-to-vol ratio = annualized carry / ATM implied vol
```

Of the three volatility figures, only ATM implied vol enters this formula.

**Writing it up.** The report must open with the USDJPY carry-to-vol ratio and an overall assessment, which is one of attractive, moderate or unattractive. Tables then supply the supporting data: spot and forward pricing, the carry term structure, a vol surface snapshot and historical context.